Kenji has an agent and an environment set up, and before writing application code he wants to start one conversation from his terminal. He is unsure which address and headers to use.

Claude Managed Agents sessions are created with a POST to `https://api.anthropic.com/v1/sessions`. The curl call carries four headers: the JSON content type, the API version `2026-10-21`, the beta flag `managed-agents-2026-04-01`, and the API key as a bearer token.

```bash
curl https://api.anthropic.com/v1/sessions \
    -H 'Content-Type: application/json' \
    -H 'anthropic-version: 2026-10-21' \
    -H 'anthropic-beta: managed-agents-2026-04-01' \
    -H "Authorization: Bearer $ANTHROPIC_API_KEY" \
    -d '{
          "agent": "agent_011CZkYpogX7uDKUyvBTophP",
          "environment_id": "env_011CZkZ9X2dpNyB7HsEFoRfW"
        }'
```

Kenji sets `ANTHROPIC_API_KEY` in his shell and substitutes his own IDs. The `Authorization` header uses double quotes so that the shell expands the variable. Claude Platform on AWS and Google Cloud (Anthropic managed) use different URLs and credentials.